**Dr. Peter McCaffrey on healthcare's data problem**

Dr. Peter McCaffrey is Chief Digital and AI Officer at the University of Texas Medical Branch (UTMB). In Anthropic's Qualified Health case study, he said: "The problem we face is literally one of search, retrieval, and comprehension." He called it "90% of what we do" and the place where much of the workforce burns out and most care gaps accumulate. He also said people want and deserve a level of healthcare access that the workforce can't realistically deliver without AI augmentation.